If a Java web framework has already turned an incoming Claude Managed Agents (beta) webhook into an object, writing that object back out does not give a body suitable for verification. The Anthropic Java SDK wants the original, untouched request body. Capture it as it arrives and supply it through `.body(...)` on `UnwrapWebhookParams.builder()`, whose result goes to `client.beta().webhooks().unwrap(...)`.

```java
var params = UnwrapWebhookParams.builder()
    .body(rawBody)
    .headers(Headers.builder().putAll(requestHeaders).build())
    .build();
var event = client.beta().webhooks().unwrap(params);
```